Finding out who belongs to an organization on the Claude API can be done in two ways, depending on whether a user ID is already known. Without one, `GET /v1/organizations/users` lists the organization's members; this beta Organization endpoint is called List Users. With a known ID, `GET /v1/organizations/users/{user_id}` retrieves just that member, and the endpoint is named Get User.